# How to submit one plugin from a multi-plugin repository to the Claude plugin directory

A marketplace repository can hold several plugins, but the developer portal takes them one per submission. Consider this layout:

```text
plugins/
  log-search/
    .claude-plugin/plugin.json
  release_notes/
    .claude-plugin/plugin.json
```

1. **Identify each plugin folder.** A plugin folder is one that contains the manifest `.claude-plugin/plugin.json`, whether it is the repository root or, as here, a subfolder. Pointing the portal at a folder without the manifest blocks submission with **No plugin.json**.
2. **Make each folder self-contained.** Someone installing `log-search` gets `plugins/log-search` only, so anything it runs must be in there and not in a sibling folder.
3. **Check the path.** Every folder leading to the plugin can contain only letters, digits, dots, hyphens, and underscores in its name.
4. **Check the whole repository's size.** Most checks read the plugin folder, but a few read the rest of the repository. The repository must be under 50 MiB as GitHub archives it and under 256 MiB unpacked, with fewer than 10,000 files and folders, and each file in the plugin folder must be under 5 MiB. Otherwise validation stops with **Repository too large to validate**. Separate, tighter limits on files in the plugin folder hold a version for a reviewer.
5. **Start the submission.** Open claude.ai/directory/manage, select **Submit new**, choose **Plugin bundle**, and enter the repository on the **Source** step. Enter the plugin path with the repository's capitalization: `plugins/log-search`, not `Plugins/Log-Search`. A mismatch, like a disallowed folder name, stops validation with **Couldn’t validate that repository**.
6. **Validate and submit that plugin alone.** Trying to submit several together is blocked with **Pick one plugin first** when you select **Submit for review**. Repeat the process for `plugins/release_notes`.